Redact a Memory Version is the operation in Anthropic's beta API that redacts one memory version in a memory store. A memory version records a single change to a memory. The operation is a POST request, and its path names the store and the version before ending in `/redact`:

```
POST /v1/memory_stores/{memory_store_id}/memory_versions/{memory_version_id}/redact
```